**Which skill in the Dx Devextreme plugin deals with buttons, like handling clicks or adding an icon?**

That is devextreme-button. This skill, included in the Dx Devextreme plugin that DevExpress makes for the Claude marketplace, helps developers use the DevExtreme Button component, whose identifier is dxButton. It is meant for use when someone asks about topics such as Button configuration, click handling and icons, so both of your examples fall within it. The skill applies to the Button component in Angular, React, Vue, jQuery and ASP.NET Core Controls, the same five targets that the plugin covers as a whole.